**So if I understand it, attaching a workspace to a federation rule in the Claude API has its own endpoint under the rule, and I can list the rule's workspaces from that same place?**

That's right. Among the Claude API's workload identity federation endpoints, each federation rule has a nested `workspaces` path. A `POST` there adds a workspace to the rule, and a `GET` there lists the rule's workspaces:

```
POST /v1/organizations/federation_rules/{federation_rule_id}/workspaces
GET  /v1/organizations/federation_rules/{federation_rule_id}/workspaces
```

Adding and listing each require an OAuth access token with the `org:admin` scope. An Admin API key is not accepted for either request.